For each reconciliation break it traces, the break-trace skill in Anthropic's GL Reconciler plugin (`anthropics/financial-services`) returns a JSON object with five fields. They are `key`, `root_cause` (one sentence), `owner`, `expected_clear_date` (a YYYY-MM-DD date or null) and `action`. A break is a mismatch between the general ledger and a subledger. The skill shows the shape as:

```json
{
  "key": "...",
  "root_cause": "one sentence as above",
  "owner": "ops | reference-data | accounting | upstream-system",
  "expected_clear_date": "YYYY-MM-DD or null",
  "action": "monitor | adjust | raise-ticket | suppress"
}
```